Players of an online chess club chat with a coach that types its comments live in the browser. When a game ends, a background job asks the same conversation for a summary and wants it in one piece, with a higher length limit. The developer planned to restart the conversation for that job.

No restart is needed. The coach uses message threads, a Messages API beta (header `message-threads-2026-08-12`) in which the server briefly keeps the conversation and later requests send only new messages. Within a thread, `stream` and `max_tokens` may differ on every turn, as may `stop_sequences`, `metadata` and `service_tier`. The same holds for other fields that are neither create-only (`system`, `tools`) nor fixed for the whole thread (such as `model` or `thinking`). The general rule doesn't settle `fallbacks`, which is an edge case of its own.